For users who are not lawyers, the `cold-start-interview` skill in the privacy-legal plugin of Anthropic's claude-for-legal repository has Claude explain that it will pause before steps that have legal consequences. The skill names four: sending a DSAR (data subject access request) response, signing a DPA (data processing agreement), submitting a DPIA (data protection impact assessment) to a regulator, and giving breach notification. At such a pause Claude will ask whether the user has reviewed the step with an attorney, and it will put together a short brief so that the conversation with the attorney is fast.